**In Claude Code, one sub-agent got refused by Fable 5. Is my whole session on Opus now?**

*New to this. I had Claude Code delegate some work to sub-agents, one of them hit a refusal, and I'm wondering what model I'm talking to.*

No, the switch is limited to that sub-agent. Claude Fable 5 runs automated safety checks on every request, and a blocked request produces a refusal. In Claude Code, only the sub-agent that hits the refusal falls back to Opus. The rest of your session, including the other sub-agents, continues on Fable 5.

Applications that run multiple Fable 5 agents through the API behave the same way: fallback moves just the agent that was refused.